**What happens without a Vercel KV store**

A fresh Vercel Sandbox is created on every webhook delivery when the Vercel self-hosted sandbox quickstart in anthropics/claude-quickstarts is deployed without Vercel KV, the optional store that enables sandbox reuse. That can leave a session with a second runner process executing its tools. The cost is wasted resources rather than incorrect behavior, and the reason is deduplication of tool calls, which is done by `SessionToolRunner`.